**Cycle times, yields and scrap value in a customer 8D**

Machine capability, cycle times, yields, and supplier pricing and terms are all kept out of the 8D report that goes to a customer, under the heading "internal process detail". Scrap value, rework hours, internal rates and the escape's financial impact are removed as well, under the heading "cost". Both headings are categories in the redaction pass, the step that prepares an internal 8D for a customer, defined by the root-cause-capa skill in Anthropic's Claude for Manufacturing plugin.